Suppose a team on Claude Models on Google Cloud (Anthropic managed) wants the beta Enterprise Frontier Safeguards (EFS) to cover some requests and skip others. Because the feature reaches all requests and all models inside an enabled workspace, the dividing line is the workspace itself. Covered traffic goes to a workspace where EFS is turned on, and the rest goes to a different one. The enabled workspace has to be something other than the Default Workspace, which isn't able to use EFS.